`` `tool_result` blocks must come before other content `` can be triggered in the Claude Messages API by content that occupies its own `user` message right before a late result. In async tools, a late result is a `tool_result` block following an earlier result of the same call. For this arrangement there are two valid fixes: move the content to a position after the results, or drop it from the request.